**Motion in the `<frontend_aesthetics>` prompt**

The `<frontend_aesthetics>` snippet, Anthropic's sample system prompt for frontend design with Claude models such as Claude Opus 4.5 and Claude Opus 4.6, gives this instruction on animation:

```text
- Motion: Use animations for effects and micro-interactions. Prioritize CSS-only
solutions for HTML. Use Motion library for React when available. Focus on high-impact
moments: one well-orchestrated page load with staggered reveals (animation-delay)
creates more delight than scattered micro-interactions.
```

The implementation choice thus depends on the stack, with CSS first for HTML and the Motion library for React projects that have it.